**GPLv3 section 5(d): interactive user interfaces**

Section 5(d) of the GNU General Public License v3.0 is one condition for conveying a modified work in source form. If the work has interactive user interfaces, each must display Appropriate Legal Notices: a convenient, prominently visible feature that shows a copyright notice and tells the user about the absence of warranty, the right to convey the work under the license, and how to view the license. One exception applies. If the original Program has interactive interfaces that do not display these notices, the modified work need not make them do so. THIRD_PARTY_NOTICES.md in anthropics/skills reproduces the license for FFmpeg 7.0.2.